**My Managed Agents environment is `limited` with `allow_package_managers` and `allow_mcp_servers` both True. Shouldn't the web tools work now?**

Not with that config alone. Under `limited` networking in Claude Managed Agents, `web_search` and `web_fetch` reach only the hosts named in `allowed_hosts`. This Python setting names none:

```python
"networking": {"type": "limited", "allow_package_managers": True, "allow_mcp_servers": True}
```

In such an environment both tools come back with no page and no search result, even when the agent has them enabled. To fix it, add the sites that the job reads to `allowed_hosts`. There is a side effect to weigh when you pick them: each host on the list is open to the sandbox too, and not only to the two web tools.